**Q: We want to tidy up the name of an MCP server that we push to staff in Claude Desktop. That's only a label, right?**

It is more than a label. In Claude Desktop on 3P (third-party), each entry in `managedMcpServers`, the managed-configuration key for MCP servers that an organization pushes to users, has a required `name` string, and no two entries can share one. Changing that name resets each user's on/off choice, tool permissions and device sign-in for the server. In practice, a server that someone had switched off can be on again, and a tool that they had blocked is no longer blocked. A rename can also break the match with a plugin's server, so treat it as a change that affects every user.